Commenting on an issue in the Canopy project management app takes two inputs: the issue's UUID and a body at least one character long. The complete comment record also holds its own ID, an author ID, creation and update timestamps, and an edited flag that is false by default. In the Canopy build plan, found in Anthropic's archived `riv2025-long-horizon-coding-agent-demo` repository, the inputs form the Zod object `CreateCommentSchema` and the complete record is `CommentSchema`, which adds:

```typescript
id: z.string().uuid(),
authorId: z.string().uuid(),
isEdited: z.boolean().default(false),
```